**Vault capacity**

A vault, the credential store in Claude Managed Agents (beta), holds a maximum of 20 credentials. The constraint applies to all credential types, including MCP credentials (keyed by `mcp_server_url`) and environment-variable credentials (keyed by `secret_name`). Plan the contents of each vault so that they fit within 20 entries.